**The release that brought Managed Agents to Bedrock users in Python**

A team working on Amazon Bedrock that wants to use Claude Managed Agents from Python relies on SDK support first published on 2026-12-01. An error code concerning storage readiness, `storage_not_ready`, was added on the same date. Both changes belong to version 2.16.0 of the Anthropic Python SDK, where they were the two API features of the release.